A law firm partner is choosing the first task for an AI trial and is tempted to use an unusual dispute with a great deal riding on it. Anthropic's adoption roadmap in "Claude for the legal industry" warns against piloting Claude on novel or high-stakes matters without strong human review. It advises picking work that is document-heavy and standard-shape instead. For a law firm like hers, that could be diligence document review or first-draft research memos. An in-house team might choose NDA triage or the drafting of privacy impact assessments (PIAs). Under that advice, she would start the pilot on diligence review or research memos, and would bring in the unusual dispute only with strong human review in place.